The CONTRIBUTING.md file of the anthropics/anthropic-sdk-java repository warns about running the SDK's tests without a mock server, the server generated from the OpenAPI spec that most tests run against. In that situation the suite "does not merely fail": a large number of tests never run at all. A green result is therefore not meaningful, and contributors are told to check that the test count looks complete.